**Hybrid search strategy**

Hybrid search is a retrieval strategy for retrieval-augmented generation (RAG) described in Anthropic's Claude with Google Cloud's Vertex AI course. It sends the user's question through two searches in parallel: semantic search, which matches by meaning, and lexical search, which matches exact terms. It then merges both result sets into a single, more comprehensive result set, which gives better coverage.